**Can I give Bedrock an ARN for Claude, or does it have to be the short ID?**

An ARN (Amazon Resource Name) works. On Amazon Bedrock's `bedrock-runtime` endpoint you normally pass an inference profile ID, meaning a routing prefix, a period and the base model ID, such as `global.anthropic.claude-opus-5-6` for Claude Opus 5.6. In its place you can pass the inference profile's full ARN, which has this form:

```text
arn:aws:bedrock:{region}:{account-id}:inference-profile/{inference-profile-id}
```

Replace `{region}` with the AWS region and `{account-id}` with the AWS account ID. The last placeholder takes the whole inference profile ID, with its prefix included.